The Spacefast plugin for Claude has tag tools at two levels, the Space and the team. (Spaces are what a Spacefast team publishes and manages.) The tools come in matching pairs: `applySpaceTagConfig` and `applyTeamTagConfig`, `approveSpaceTagRevision` and `approveTeamTagRevision`, and `abandonSpaceTagRevision` and `abandonTeamTagRevision`. All six appear in the plugin's tool list in the Claude marketplace.